**I'm new to all this and haven't signed up with Aiven. If I ask an agent for a database using the Aiven plugin for Claude, is it going to need me to have an account first?**

The plugin has a skill intended for that situation. `aiven-getting-started`, one of two skills in the Aiven plugin for Claude, is described in the Claude marketplace listing as a way to "Get an agent from zero to a working Aiven service, with or without an Aiven account, without stopping to wait for a human." An existing account is therefore not a stated precondition, and the skill is meant to let the agent proceed without pausing for a person. The listing says to use it when the user asks for a database or data service, such as PostgreSQL.